**Q: I have a little script that clears out temp files, and I'd like it to run whenever I finish working in Claude Code. Right now nothing happens when the session closes. How do I hook that up?**

Add a `SessionEnd` hook. `SessionEnd` is the hook event for the end of a Claude Code session, and without a hook configured for it, your cleanup logic never runs at that point.

Define it in `settings.json` under the `"hooks"` key. Claude Code has no standalone hooks file for project or user configuration, so a definition placed in a separate file won't run. After saving, use the `/hooks` command, which shows the active hook configurations, to verify that the `SessionEnd` hook is listed.